**`rbac_group_ids[]` on Get Token Usage By Dimension**

`rbac_group_ids[]` filters the Claude API's beta endpoint `GET /v1/organizations/analytics/usage` to token usage attributed to specific RBAC groups. It accepts up to 100 entries, either tagged group IDs (`rbac_group_...`) or bare group UUIDs. A row matches when the user belonged to any of the listed groups on the UTC day the usage occurred. Usage with no group attribution never matches. The filter cannot be combined with grouping by a tag in `group_by[]`.

```
GET /v1/organizations/analytics/usage?starting_at=2026-03-01T00:00:00Z&rbac_group_ids[]=rbac_group_...
```